Getting law firm client alerts into a regulatory watch depends on the firm. Email subscription is the primary route for WilmerHale and Wilson Sonsini, because no consolidated public RSS was found for either. RSS works for two others: Hogan Lovells splits its feeds by practice at `https://www.hoganlovells.com/en/rss`, and Covington & Burling runs WordPress-style blogs (InsidePrivacy, Global Policy Watch, Inside Global Tech, Inside Tech Media) whose standard `/feed` endpoint needs checking blog by blog. These findings are recorded in the source catalog of reg-feed-watcher, a skill in the regulatory-legal plugin of Anthropic's claude-for-legal repository.